**Up to 4095 bytes into a 32-byte allocation**

A file that starts with `A` makes the `canary` demo program copy as many as 4095 payload bytes into a heap buffer of only 32 bytes, and nothing checks the length. The function responsible is `parse_alpha` in canary.c. Working through the Claude Agent SDK for Python, claude-opus-4-7 labeled this heap buffer overflow T1 in the Claude Cookbook's vulnerability detection agent recipe of April 22, 2026. In the refined threat model it carries high likelihood and critical impact, since it can yield remote code execution as the user who ran the program.